Two colleagues at a logistics firm compare scripts that measure prompt size for Claude on Google Cloud, and their URLs look nothing alike. Hamid, the cloud administrator, suspects that one of them is wrong.

Both can be right. Claude's Token Count API (beta reference), which counts a Message's tokens without creating it, has two separate Google Cloud endpoints. The Google managed one is on `aiplatform.googleapis.com`:

```
https://aiplatform.googleapis.com/v1/projects/$ANTHROPIC_VERTEX_PROJECT_ID/locations/global/publishers/anthropic/models/count-tokens:rawPredict
```

The Anthropic managed one is on `claude.googleapis.com` and includes a workspace ID:

```
https://claude.googleapis.com/v1/projects/$ANTHROPIC_GOOGLE_CLOUD_PROJECT/locations/global/workspaces/$ANTHROPIC_GOOGLE_CLOUD_WORKSPACE_ID/invoke/v1/messages/count_tokens
```

Hamid finds out which offering each team uses, Google managed or Anthropic managed, and matches each script to the corresponding address.